A team tags every chat, uses Research heavily in claude.ai, and still finds cost with no tag value in its report. Nothing is misconfigured. For each Research run, a portion of the cost is recorded without a value, whether or not the chat carries a tag. The Usage and Cost Analytics API on Claude Platform, whose tag reports are in beta (header `analytics-usage-cost-2026-08-24`), places that portion in rows where `tags.claude_apps`, the chat and session tag field, is `null`.